**How an invented quote ruins an impeachment**

If a lawyer confronts a witness with a prior statement that was made up, the witness can disavow it, the transcript will offer no support, and the impeachment is destroyed. To prevent this, quotation marks are reserved for passages that are at hand word for word and can be cited, whether the speaker is the witness, another deponent, opposing counsel, the court or a record document. The rule appears in the deposition-prep skill of Anthropic's litigation-legal plugin, which applies it to deposition outlines.